**User profile attribution across Anthropic's agent products**

The user profile ID, a `uprof_` value that lets Anthropic tell one end customer's traffic apart, is handled differently by each agent product. Claude Code and the Claude Agent SDK can carry it as a custom header:

```text
anthropic-user-profile-id: uprof_011CZkZCu8hGbp5mYRQgUmz9
```

On Amazon Bedrock, that route is replaced by contacting your account team. Claude Managed Agents sessions ignore the header entirely, and their usage is attributed to no end customer. Anyone serving end customers through Managed Agents should also contact their account team.